Knowing whether each trusted certificate authority (CA) on a Claude Enterprise MCP tunnel belongs to a real deployment takes two lists. One comes from the organization's own systems: the CA fingerprint printed from each install, with no exception for a stopped install or for one that shares a host or cluster. The other is what the tunnel's page shows. Matching the first against the page's **Certificates** list, after setup and on a recurring schedule, completes the comparison.